**Q: We've run a few large Java upgrades ourselves. My understanding is that Anthropic's legacy modernization webinar demos a Java version upgrade on a big codebase, plus a move off COBOL. Is that right?**

Yes, both are among the demos in Anthropic's on-demand webinar "Modernizing Legacy Code with Claude Code." One demo shows Claude Code carrying out a migration from COBOL to Java. Another shows an upgrade from Java 8 to Java 17 on a codebase of roughly 500,000 lines. That line count is an approximation, and it describes the Java upgrade, not the COBOL migration. Anthropic's Applied AI and Claude Code teams present these as live demos on real codebases.